**Cache invalidation from tools, images, thinking and effort**

Cache invalidation in Claude prompt caching can be triggered by features that otherwise work alongside it, including tool use, vision and thinking. Changing whether a prompt contains images breaks the cache, as does modifying tool use settings. Switching thinking modes, or changing the budget in extended mode, invalidates cached message prefixes and can invalidate cached system prompts and tools too, because the thinking configuration is rendered into the prompt. A new `output_config.effort` value can have the same effect.